**Q: Beyond hitting a length, what makes a company research draft acceptable under Anthropic's initiating-coverage skill?**

Length is one requirement, since each section must meet its minimum word count, but the quality standards for Task 1 (Company Research) in the initiating-coverage skill of Anthropic's financial-services repository go further. On content, the analysis should be substantive and not just descriptive, use specific examples and quantitative data, cite sources throughout, and maintain objectivity and balance.

On style, the writing takes a professional, analytical tone, leads with key insights, uses concrete examples and data, and avoids generic statements. Citations appear in both the content and the writing standards.